An application that sends ten requests through the Anthropic C# SDK gets ten OpenTelemetry spans from it, one for each request sent. The condition is that the application has added the SDK's sources to its OpenTelemetry tracer provider. The name to register ends in `*`, and the full call is `AddSource("com.anthropic.sdk.csharp*")`.